**Refactoring recipe: shortening long chats without stranding Claude's thinking**

A support assistant on `claude-fable-5-2` (Claude Fable 5.2, a model with preserved thinking) keeps its history short. When a chat grows long, the code replaces the oldest turns with a summary that it wrote itself and resends the latest turns untouched, thinking blocks included.

**Why this breaks.** Every thinking block reasons about its prefix, meaning `system`, `tools` and all the messages before it. The Claude API's prefix check compares that prefix whenever thinking is sent back. The latest turns look unchanged, but the older turns were part of their prefix, and those turns are now different.

A three-turn conversation shows how far an edit reaches:

- Rewrite turn 2's message, and thinking 2 and thinking 3 turn invalid while thinking 1 holds.
- Alter `system` or `tools`, and thinking 1, 2 and 3 are all invalid.
- Leave everything alone and add message 4, and nothing is lost.

Thinking 4, which Claude produces after any of these, is valid. The earlier the edit sits, the more existing thinking lies behind it, and client-side trimming edits the earliest messages.

With prompt caching, rewriting old turns means missing the cache. Under the prefix check the same rewrite invalidates the thinking that follows it.

**Pick one of two fixes.** They apply to code that trims, collapses or summarizes older turns and keeps the newest ones as they were.

1. Hand the summarizing to the API, so that the API writes the summary in place of your code.
2. Keep your own shortening logic, and remove the thinking from the turns that you keep.